Changing the instructions Claude Tag uses in one Slack channel doesn't normally take an admin role. Two conditions must both hold: you are in the channel, and you belong to the Claude organization. Being in the Slack channel alone is not enough. An admin can take this ability away by restricting editing to admins. When editing is open, follow the **Configure** link under any of Claude's channel replies to the channel's claude.ai page and edit the **Channel instructions** field.